Overnight, Rashid's sync service retried the same transcript request hundreds of times with growing delays, and every attempt was refused with a 403. His retry wrapper treats all failures as temporary.

This one is not temporary. When the Compliance API endpoint `GET /v1/compliance/apps/sessions/remote/{claude_remote_session_id}/messages` returns 403 with the `error_code` `organization_compliance_restricted` in `error.details`, an organization's compliance settings do not allow its remote sessions to be read through the Compliance API. The restricting organization can be the one the session belongs to, or the one the API key belongs to, so Rashid has to consider both.

A retry does not help until those settings change. His service should look in `error.details` for this `error_code`, stop retrying when it finds it, and flag the session for a person to follow up on.